**Gaps where stitched-together replies join**

*Passages vanish at the seams of our long Claude reports. We concatenate text across "please continue" requests, and these requests have Resumable Messages turned on. Bug in our string handling?*

More likely the two techniques are clashing. Resumable Messages, a beta feature of the Claude Messages API, lets one turn span several requests. When a request enables it and the response is truncated, `content` leaves out the incomplete block. Your concatenation only sees what is in `content`, so text can be lost between one reply and the next.

Replace the prompt-based continuation with the resume-a-turn steps of Resumable Messages for those requests. The feature's steps also take precedence over the usual handling of `tool_use`, `pause_turn`, `refusal` and `model_context_window_exceeded`. Concatenation remains a workable pattern for requests that don't enable the beta.